# Questions and answers: writing a redlining script with the docx skill

These questions concern the docx skill, one of the example skills in Anthropic's article "How to create Skills: Key steps, limitations, and examples", dated November 19, 2025. Redlining is the skill's name for reviewing a Word document with tracked changes.

**What library does the script use?**
It uses the Document library, a Python library for OOXML manipulation. The library works at two levels: high-level methods cover common operations, and direct DOM access is available for complex scenarios.

**What does the script do, in order?**
The skill tells Claude to find nodes with `get_node`, implement the changes, and finish with `doc.save()`. Patterns are in the "Document Library" section of the skill's `ooxml.md` file.

**Which changes belong together in one script?**
Related ones. They can share a document section, such as "Definitions" or "Termination clause". They can share a type, such as "Date changes", "Party name updates" or "Legal term replacements". They can be close to each other, as in pages 1-3 followed by pages 4-6. Ordering by complexity is also suggested, with simple text replacements handled before complex structural changes.

**What should a single replacement look like in XML?**
The skill's example turns "The term is 30 days." into "The term is 60 days." The good edit deletes only the old number and inserts only the new one:

```xml
<w:del><w:r><w:delText>30</w:delText></w:r></w:del><w:ins><w:r><w:t>60</w:t></w:r></w:ins>
```

The words before and after stay in their original `<w:r>` text runs.

**What does the skill show as the wrong way?**
The bad edit wraps the whole old sentence in `<w:del>`, the deletion tag, and the whole new sentence in `<w:ins>`, the insertion tag, although only two characters were to be replaced.